**My authorize URL redirects too fast to edit**

*I'm trying to simulate Continue with Claude on our test server, but the endpoint bounces to the login page before I can touch the address bar. What's the trick?*

Open the browser's network panel and copy the authorization endpoint's URL from there.

The full procedure for testing sign-up from a connector, a feature of the signing in with Claude beta, starts with adding your test server to Claude as a custom connector and connecting it. Once you have the endpoint's URL, append the parameter that Claude sends when someone chooses **Continue with Claude**, then load the URL again:

```text
&idp_hint=claude
```

If you built the optional **Continue with Claude** page, click its button.